`tls.crt` and `tls.key` have arrived from the certificate team at a garden-supply wholesaler, and the issuing certificate authority (CA) is already added to the tunnel. The developer connecting the stock-level MCP server to Claude Enterprise needs to get the files into the deployment.

Three steps finish the MCP tunnel's "Your own server certificate" option on Docker Compose. First, check the server certificate, and continue only if it passes. Second, delete the `setup` service from `docker-compose.yaml`, since this option runs no setup component. Third, from the deployment directory, give the certificate and key to the stack's proxy (`mcp-proxy`):

```bash
sudo install -m 0600 -o 65532 -g 65532 /path/to/tls.crt /path/to/tls.key data/
```

The files land in `data/` with mode 0600, owned by 65532:65532, the user that the containers run as. No renewal job exists under this option, so renew the certificate before it expires.